`message.stopReason().orElse(null)` yields the value that Java code compares with `BetaStopReason.MAX_TOKENS` to find a turn that hit the token limit. In the Java SDK's beta tool runner for the Claude API, a match leads either to a break that accepts the truncated response (once the budget is at the ceiling, 8192 here) or to a retry with a doubled budget. Because parameters change only on this branch, normal turns auto-append and the loop exits when no tool calls remain.

```java
long ceiling = 8192;

for (BetaMessage message : runner) {
    if (BetaStopReason.MAX_TOKENS.equals(message.stopReason().orElse(null))) {
        long current = runner.params().maxTokens();
        if (current >= ceiling) {
            break;
        }
        long doubled = Math.min(current * 2, ceiling);
        runner.setNextParams(runner.params().toBuilder()
            .maxTokens(doubled)
            .build());
    }
}
```